Eighty test requests need to pass through a youth football league's Claude scheduling assistant, several times each. Its developer is unsure where the eval runner should plug in.

The claude-api skill gives three ways for a runner to invoke the app:

1. Call the real entry point directly.
2. Hit the real production API or endpoint with test or mock user IDs.
3. Call a thin test-mode wrapper around the entry point that mocks only the dependencies touching production.

The right choice is whichever is closest to production while still safe to run N times in a row. If the assistant only proposes fixtures, the real entry point is safe to repeat. If it also saves fixtures and emails parents, a test account or the wrapper becomes the better fit. Rebuilding the Claude API call inside the runner is not among the options.